Skills, hooks, and Model Context Protocol (MCP) servers can all arrive in Claude Code through one route, which is installing a plugin. An MCP server therefore has two ways into the Claude Code VS Code extension: a user can add one by hand in the `/mcp` dialog, or install a plugin that adds one. Someone who wants skills or hooks added to Claude Code can likewise look for a plugin that supplies them.